Looking up one header on a Claude API reply follows the C# try-pattern. The code tests a call in an `if`, declares `out var values` inline, and uses the values inside the branch. With the Anthropic C# SDK, the object being queried is the raw response obtained from `client.WithRawResponse.Messages.Create(...)`, and the method that does the lookup is `TryGetHeaderValues`.

```csharp
// response comes from client.WithRawResponse.Messages.Create(...)
if (response.TryGetHeaderValues("anthropic-ratelimit-requests-remaining", out var values))
    Console.WriteLine(string.Join(", ", values));
```